Lunchtime traffic hit a cinema chain's showtime assistant, and the server count sat at exactly two. The night before, an engineer had stopped the automatically scaled servers for an upgrade and revived them by adding these options to the server's `helm upgrade` command:

```bash
--set server.autoscaling.enabled=false --set server.replicas=2
```

That was only half of the procedure. For self-hosted Claude Managed Agents on Kubernetes, autoscaled servers that were stopped for an upgrade, rollback or restore need the command twice in a row. The first run, with the options, gets them off zero replicas but disables autoscaling. When the servers are ready, a second run without the options turns autoscaling on again.

Two things can show up along the way. The number of servers briefly drops to one on the second run. Helm can also report a conflict, and the documented fix for `.spec.replicas` conflicts covers that case.